**What a Claude plugin is made of**

A developer who wants a product or a workflow to be available inside Claude builds a *plugin*. A plugin is a package that a person adds one time and can then use on claude.ai, in the Claude desktop and mobile apps, in Cowork, and in Claude Code.

Four kinds of pieces can go into the package:

- **An MCP connector** gives Claude a way to reach the developer's product or data. The connector points at an MCP server, and the developer is responsible for building and hosting that server.
- **Skills** teach Claude how the developer's workflows run: the sequence of steps, the defaults to apply, and what good output looks like. Each is written as a `SKILL.md` file inside the plugin, made of frontmatter and instructions, and it can come with reference files and scripts.
- **An MCP App** lets the connector show interactive UI in the conversation. It is optional.
- **Commands and agents** round out the list. A command is a named action, and an agent is a specialist that Claude can delegate to.

These pieces can be combined in any way, and none of them is mandatory. A plugin holding nothing but skills is complete, and so is one holding only a connector. A company with a scheduling product, for instance, might ship a connector so that Claude can reach the calendar data, along with a skill that describes how the company books meetings. A writer who only wants to share an editing routine can ship that one skill as the whole plugin.